**Q: What does an answer from Claude.ai about slow code look like?**

Anthropic's article "Optimize code performance quickly" (October 6, 2025) gives an illustrative exchange. A user writes, "This function is slowing down our user dashboard. How can I make it faster?" and pastes a 20-line function with nested loops. Claude's reply names two main bottlenecks. First, the nested loop creates O(n²) complexity, meaning the work grows with the square of the input size. Second, the function makes a database call inside the inner loop. Claude then offers an optimized version that uses a single query and a hash map lookup in place of the repeated calls.